Yusuf is building a trivia game for Zoom and wants to group scores by player and by meeting. His server already decrypts the data that Zoom sends when it loads the game, but he isn't sure what the short field names mean.

The Zoom Apps architecture reference in the partner-built Zoom plugin, in Anthropic's knowledge-work-plugins repository, lists what the decrypted `X-Zoom-App-Context` header contains. `uid` is the Zoom user ID. `mid` is the meeting ID, included if the user is in a meeting. `aud` is the app's client ID, `iss` is the issuer, `marketplace.zoom.us`, and `ts` is a timestamp.

Yusuf can key players on `uid` and group rounds on `mid`. Because `mid` depends on the user being in a meeting, his code has to handle its absence.